The `tools` array of a Managed Agents agent can hold the agent toolset and an MCP toolset together. In the Claude PHP SDK (1.0.0 or later; older versions need `type:` on most `::with()` calls), `BetaManagedAgentsAgentToolset20260401Params` takes a `defaultConfig` and a `configs` list. The array below sets the auto permission policy, under which a call can pause for approval, and turns off web fetch and web search. All of these beta classes are in `Anthropic\Beta\Agents`.

```php
use Anthropic\Beta\Agents\BetaManagedAgentsAgentToolset20260401Params;
use Anthropic\Beta\Agents\BetaManagedAgentsAgentToolsetDefaultConfigParams;
use Anthropic\Beta\Agents\BetaManagedAgentsAutoPolicy;
use Anthropic\Beta\Agents\BetaManagedAgentsMCPToolsetParams;
use Anthropic\Beta\Agents\BetaManagedAgentsWebFetchToolConfigParams;
use Anthropic\Beta\Agents\BetaManagedAgentsWebSearchToolConfigParams;

$tools = [
    BetaManagedAgentsAgentToolset20260401Params::with(
        defaultConfig: BetaManagedAgentsAgentToolsetDefaultConfigParams::with(
            permissionPolicy: BetaManagedAgentsAutoPolicy::with(),
        ),
        configs: [
            BetaManagedAgentsWebFetchToolConfigParams::with(enabled: false),
            BetaManagedAgentsWebSearchToolConfigParams::with(enabled: false),
        ],
    ),
    BetaManagedAgentsMCPToolsetParams::with(mcpServerName: 'github'),
];
```